**I tried `page=2` to get the second batch of Claude Tag Bundle domains. Isn't that how paging works here?**

The `page` parameter isn't a page number. List Bundle Domains, a beta organization endpoint of the Claude API, uses cursor pagination. Every response includes a `next_page` field, and its value is an opaque cursor, meaning a string you pass back unchanged rather than build or interpret. Make the first request without `page`, since the parameter is optional. Then copy `next_page` into the `page` query parameter of the next request:

```
GET /v1/organizations/claude_tag/bundles/{bundle_id}/domains?page=<next_page value>
```

Repeat until `next_page` is null, which marks the last page of results.